The chat window in Anthropic's Claude insurance assistant example, a Python Streamlit app, starts empty even though the history already has two messages. When session state has no `"messages"` key yet, the app stores `{"role": "user", "content": TASK_SPECIFIC_INSTRUCTIONS}` followed by `{"role": "assistant", "content": "Understood"}`. Rendering then begins after that pair:

```python
for message in st.session_state.messages[2:]:
    # ignore tool use blocks
    if isinstance(message["content"], str):
        with st.chat_message(message["role"]):
            st.markdown(message["content"])
```

What hides the opening exchange is the `[2:]` slice on `st.session_state.messages`.